Kwame, a backend developer, keeps three Claude Code session windows open in Claude Desktop: one for an API, one for a migration, and one for tests. He avoided quitting the app, and before a reboot he wrote down which windows were open so that he could rebuild his setup the next morning.

Session-window restore replaces that note. Claude Desktop added it in v1.26832.0, released on 2026-08-06. Claude Code session windows that were open when the user quit the app reopen the next time the app is launched. For Kwame, on v1.26832.0 or later, this means quitting Claude Desktop with the three windows still open. At the following launch, the API, migration, and test windows come back without him opening each one again.